At a museum, a visitor kiosk displays `response.content[0]` as Claude's answer. The shortcut holds until the app brings in the exhibit catalogue's MCP server partway through a chat, and the first block is no longer the reply text.

This is expected with the Messages API beta for adding an MCP server mid-conversation (headers `inline-tools-2026-09-15` and one `mcp-client` header). The response opens with an `mcp_tool_listing` block for every server whose tool list the API fetched. Each such block has `mcp_server_name`, identifying the server, and `tools`, the list of its tools. The kiosk should therefore branch on each block's `type` rather than rely on position. With the Python SDK and a model such as `claude-opus-5-6`:

```python
for block in response.content:
    match block.type:
        case "mcp_tool_listing":
            print(block.mcp_server_name, [tool.name for tool in block.tools])
        case "text":
            print(block.text)
```